Trial is close, and a paralegal has to tell the lead attorney who testifies to what, which exhibits come in through whom, and in what sequence.

When told the case is at trial, the `/claim-chart` skill from the Litigation Counsel plugin in Anthropic's claude-for-legal repository frames its civil element chart as an order of proof. An element chart lists each thing a claim or defense requires, with pin-cited evidence beside it. At this phase the skill asks which witness proves element 1, which exhibit proves element 2, and so on down the rows, along with who authenticates the material and what the foundation is. In the skill's words, "The chart becomes the trial outline." The paralegal keeps the same chart used earlier in the case; only its framing changes for trial.